**Is it true that Claude Enterprise cost controls take about 15 minutes to set up?**

Yes, that is the figure Anthropic gives in its on-demand webinar "Scaling Claude with Cost Controls," which lists "Set up in 15 minutes" among the things viewers will learn. The 15 minutes covers three items: model defaults and entitlements, per-teammate spend visibility, and plain-English cost answers from Analytics Chat. The webinar also covers usage and cost reporting through the Analytics API, but the Analytics API is not one of the items listed under the 15-minute setup. It appears instead in the broader lightweight setup that Anthropic says one admin can turn on the same day. The webinar itself runs 45 minutes.